**Two Descriptions of the Windsor.ai Plugin, Compared**

The Claude marketplace on claude.com lists a plugin named Windsor.ai Ads and Marketing Data, which brings advertising and marketing data into Claude, Cowork and Claude Code for analysis through Windsor.ai. Its listing describes the plugin twice, and the two descriptions differ in count, setting and emphasis.

| | First description | Second description |
|---|---|---|
| Number of sources | 350+ | 325+ business data sources |
| Where it is used | Claude, Cowork and Claude Code | Claude Code, directly from the terminal |
| What users do | Analyze, report, and make changes on many sources | Query data |

The first description opens with advertising and social platforms and then widens. It adds LinkedIn, Shopify, Google Merchant Center, Amazon, Threads, Microsoft Ads, GoHighLevel, HubSpot, Salesforce and Stripe, followed by "the rest of Windsor.ai's 350+ sources." Only this description mentions modifying anything: it says the plugin can "make changes on many of them," which covers many sources but not all.

The second description is written around Claude Code and organized by kind of data. It says the plugin connects Claude Code to 325+ business data sources via Windsor.ai, so that users can query marketing, sales, CRM (customer relationship management), ecommerce, finance and analytics data from the terminal. Its named examples are Google Ads, Meta, HubSpot, Salesforce, Shopify and Stripe, "and hundreds more."

Both counts, 350+ and 325+, are claims made in the same listing. HubSpot, Salesforce, Shopify and Stripe appear by name in both descriptions.